**Reference: the four `secret_store` blocks side by side**

The `secret_store` section of the settings file moves vault credential secrets out of the database of a self-hosted Claude Managed Agents server. Without the section, the database stores the secrets. With it, each new secret goes to an external secret manager under a reserved name prefix, and a reference is all that the database keeps. The `type` setting picks the manager, and each manager has its own setting for location.

| Secret manager | `type` | Location setting | Example `prefix` |
|---|---|---|---|
| AWS Secrets Manager | `aws_secrets_manager` | `region: us-east-1` | `cma-server/prod/` |
| Google Cloud Secret Manager | `gcp_secret_manager` | `project: my-project` | `cma-server-prod--` |
| Azure Key Vault | `azure_key_vault` | `vault_url: https://my-vault.vault.azure.net` | `cma-server-prod--` |
| HashiCorp Vault | `hashicorp_vault` | `address: https://vault.internal:8200` | `cma-server/prod/` |

An AWS block consists of three settings:

```yaml
secret_store:
  type: aws_secrets_manager
  region: us-east-1
  prefix: cma-server/prod/
```

The Google Cloud and Azure blocks have the same shape, with `project` or `vault_url` in place of `region`. For Google Cloud, `project` takes the ID of the project, not its number.

HashiCorp Vault is the one block that also names how the server logs in. It needs exactly one of `approle`, `kubernetes`, or `token_file`, so a block with two methods or with none doesn't meet the requirement.

Pick these values once. If you later remove the section, change `type`, `prefix`, `region`, `project`, or `vault_url`, or point `address` at another Vault, the server stops finding the secrets that it wrote earlier. The same holds for the optional HashiCorp Vault settings `mount` and `namespace`. Restoring the old values is the only way for the server to find those secrets again.